**New tool, live conversation, Claude Fable 5.2, can't lose the reasoning. Steps?**

There are two, both on the turn the tool becomes available. First, append the definition to `tools` with `defer_loading: true`. Second, append a `role: "system"` message, after a user message, that announces it with a `tool_addition` block; this needs the beta `mid-conversation-tool-changes-2026-07-01`.

The reason this works lies in how preserved thinking is checked. The Claude API compares the prefix you send (system prompt, tools, earlier messages) against what each thinking block's signature recorded. A deferred tool that nothing has referenced yet falls outside that compared prefix, so appending it breaks nothing. A regular, non-deferred tool gets no such exemption and must never be appended to a running conversation.